The `messages` list has to be shaped correctly for Claude's on-demand compaction, the beta behind header `compact-2026-09-04`. After repeated compaction, only the latest summary block belongs in a request, and two or more cause a 400. Something must exist to summarize: a list without any `user` or `assistant` content returns 400 `compaction_nothing_to_summarize` until you include one such message. The block must also lead the list, so delete the messages it summarized; leaving any ahead of it returns 400 `compaction_block_misplaced`.